Out of the box, the Accounting Email Listener keeps running and looks at Gmail every 5 minutes, because its `main()` function calls `listener.run_continuous(check_interval_minutes=5)`. The listener is the Python script `accounting_email_listener.py` in the email-agent demo of the anthropics/claude-agent-sdk-demos repository. When a scheduler such as cron should trigger each check, the script needs to run once and then exit. That behavior is single run mode, enabled by editing `main()` so it calls this line instead:

```python
listener.run_once()
```